Kwame supports data scientists at an energy company. Their tickets share a pattern: on very large requests the desktop app sits silent, gives up after roughly five minutes, and fails the same way on the next attempt.

In Claude Desktop on 3P (third-party), that timing fits a proxy that buffers the provider's SSE (server-sent events) `ping` events. When pings are buffered, the session sees no bytes, and each attempt fails after about five minutes, or later if `inferenceStreamIdleTimeoutSec` was raised. Kwame's first step is to make the LLM gateway and any proxy on the route stream responses without buffering, pings included. Raising the key while pings are still buffered moves the failure later. The case for raising `inferenceStreamIdleTimeoutSec` is a different one: the provider needs longer before its first output on a large request.